Client notes were always available to a fitness studio's training-plan agent while its worker polled around the clock. The team is now rewriting it in TypeScript so that a notification handler claims each job, and they want the notes to stay reachable.

The detail to carry over is the work item's secret. In Claude Managed Agents (beta), a self-hosted worker needs this per-session secret to mount memory stores. A worker that polls with `run()` (`Run()` in Go) already has it, which is why the always-on version required no extra step. A webhook handler claims items itself, so it has to forward the secret to the method that runs each item:

- TypeScript: `workSecret` on `handleItem()`
- Python: `work_secret` on `handle_item()`, as in `work_secret=work.secret`
- Go: `WorkSecret` on `HandleItem()`